**Two small annoyances in Claude Code: "Unknown skill" errors that don't tell me the right name, and approval prompts when artifact database reads get saved. Did either get attention?**

Claude Code 2.1.269 addressed both. The Skill tool's "Unknown skill" error was improved so that it names the plugin skill's full name when the bare name matches exactly one plugin skill. A bare name is the short form of a skill's name, and the hint is tied to that single-match case.

The second item is a behavior change. Artifact database reads that save into the session scratchpad no longer stop for working-folder approval. The change applies specifically to reads whose save destination is the session scratchpad.